**Questions and answers about the Fakechat plugin for Claude Code**

*I came across something called Fakechat while browsing Claude plugins. What is it, exactly?*

Fakechat is a plugin listed in the Claude plugin marketplace on claude.com. It gives Claude Code a web chat that runs on localhost, which means the chat is served from your own machine. The interface is styled after iMessage. The marketplace listing sums it up this way: "Localhost iMessage-style web chat for Claude Code — test surface with file upload and edits. No tokens, no access control." The listing also links to the plugin's source code for anyone who wants to read it.

*Is Fakechat meant to be an everyday messaging app for talking to Claude Code? That's how I read it at first.*

No, its stated role is testing. The Claude marketplace listing calls Fakechat a "test surface" for Claude Code and describes it as a "Localhost web chat for testing the channel notification flow." The iMessage-style chat that Fakechat runs on localhost is there so you can try out that channel notification flow. The resemblance to a messaging app is a matter of styling; the purpose given for the plugin is to exercise channel notifications on your own machine.

*Fakechat handles attachments too, right? And edits?*

Yes on both counts. The localhost web chat that the Fakechat plugin provides for Claude Code supports file upload, and it supports edits. Both features appear in the plugin's one-line description in the Claude marketplace on claude.com, which presents Fakechat as a "test surface with file upload and edits." If you are using Fakechat to test the channel notification flow, its iMessage-style chat is therefore not limited to plain text, since uploading a file and making an edit are available there as well.

*I've connected plenty of chat integrations before, and they usually want credentials and some outside account. What does Fakechat need, and does it restrict who gets in?*

Fakechat, the localhost web chat plugin for Claude Code, uses no tokens and relies on no third-party service. It also has no access control, so the plugin itself does not restrict who can use the chat. The Claude marketplace listing puts all three points in one sentence: "No tokens, no access control, no third-party service." Those statements describe a plugin whose stated job is to serve as a test surface for the channel notification flow, running on localhost.